A technical director at a game studio has a large codebase and wants an outside check on its architecture. She assumes only the top-tier model could be trusted with that kind of review, and she wonders whether a mid-range model would be enough. One piece of evidence comes from Epic, quoted on Anthropic's Claude Platform page. Epic said that in its early testing, Claude Sonnet 5.5 "cleared the same quality bar you'd expect from a higher-tier model." The two tasks named were a system design audit and a data-flow review, and Epic said the model held up on both. This is Epic's own account from early testing, not a general guarantee. The same page lists Sonnet 5.5 at $2 per million input tokens and $10 per million output tokens.